A deterministic detector proposal, in the fraud-detection skill of Anthropic's anthropics/healthcare repository, is a JavaScript stub whose path follows this pattern:

```
scripts/dNN-*.js
```

The skill proposes one when a newly found pattern amounts to a SQL join plus a threshold against a reference table that can be cited. Before the stub is considered worth a human's review, it has to go through a false-positive gate.